`/status` and `claude doctor` report how Claude Code handled restricted OpenTelemetry variables found in project or local settings. Each shows which variables were ignored and which ones turned telemetry off, listing names and never values. The restricted group, enforced in v2.1.282 or later, covers variables such as `CLAUDE_CODE_ENABLE_TELEMETRY` that turn telemetry on, choose where it goes, or choose what it captures. A local interactive session also shows a startup notice when either file sets one of them.